**What the native Claude API offers beyond OpenAI compatibility**

The native Claude API, meaning Anthropic's own interface rather than the layer that accepts OpenAI SDK requests, gives access to the complete feature set, including PDF processing, citations, thinking and prompt caching. It also comes first in Anthropic's priorities for reliability and effectiveness. The OpenAI SDK compatibility layer ranks behind it, although Anthropic intends that layer to stay fully functional and free of breaking changes.